**"Couldn't show the setup proposal"**

"Couldn't show the setup proposal" signals a version mismatch in a Claude Code project: the app you have open is older than the **Setup recommendations** that Claude sent. Refresh the page or restart the desktop app, or ask Claude to propose the setup again. A project is an ongoing conversation where Claude coordinates related tasks, and the feature is in public beta on Pro, Max, Ultra, Team, and Enterprise plans.